An antiques-auction research agent lets Claude run server tools. In one test the request is refused, the second model is never called, and no exception fires. The developer suspects a bug in the retry loop.

The outcome follows from Anthropic's recovery pattern for fallback credit, a Claude Platform beta (`fallback-credit-2026-07-01`) that discounts a retry on another model when it sends the refusal's token. This refusal had no `fallback_credit_token`, so neither token-carrying retry was queued. Its content held a `server_tool_use` block (`mcp_tool_use` counts too), so the tokenless retry, which would rerun the tools, was left out as well. A shortened Python version:

```python
token = response.stop_details.fallback_credit_token
attempts = []
if token:
    ...  # queue the retries that carry the token
types = {block.type for block in response.content}
if types.isdisjoint({"server_tool_use", "mcp_tool_use"}):
    attempts.append((messages, None))
```

With `attempts` empty, nothing is sent and the refused response remains the result.